**`user.custom_tool_result` and the other events processed on receipt**

`user.custom_tool_result` is the event that supplies the result of a custom tool call to a Claude Managed Agents session. It belongs to a group of three, with `user.tool_result` and `user.define_outcome`, that the session processes the moment it receives them. Their echoed copies therefore arrive with the `processed_at` timestamp populated. Other events that you send behave differently and report `processed_at` as `null` while they are queued behind earlier ones.